A budget analyst at a government agency spends her afternoons copying tables out of Excel into a separate chat window, asking for help with formulas, and pasting the answers back. She would rather have the assistant sit next to the spreadsheet she is already working on.

Claude for Microsoft 365 fits this need. It is an Office add-in that opens Claude in a pane beside the Excel workbook, Word document, or PowerPoint presentation a user is editing, so the conversation and the file share one window.

Her agency uses Claude for Government, where Claude for Microsoft 365 is in early access. The agency requests access by contacting its Anthropic representative. A Microsoft 365 administrator is the person who then makes the add-in available to agency users in Excel, Word, and PowerPoint.